**Starting one Claude Code session on Opus**

You may want a single Claude Code session on Opus while keeping your usual default for later sessions. Picking a model in `/model` normally saves it as the default for new sessions, so a startup value suits this case. Put the model ID `claude-opus-5-5` in a small JSON object under `model`, and pass that object inline with the `--settings` flag:

```bash
claude --settings '{"model": "claude-opus-5-5"}'
```

Managed settings, where an organization has deployed them, take precedence over this flag.